Who presses Enter? That question stalls a kickoff call between a solar installation company and the vendor of its AI quoting tool. The installer will keep its own Amazon S3 bucket, and the vendor's developer has offered to run the setup scripts himself. By now three versions of a template are attached to the email thread.

Claude Platform settles both points for a customer-held bucket under Enterprise Frontier Safeguards (EFS). The customer, here the solar installer, runs the Amazon S3 setup file. Exactly one file qualifies: the one from the Create in AWS step of the **Connect storage** dialog box. That step's commands already carry the vendor's organization ID and the installer's user profile ID.

Any attachment taken from the CloudFormation or Terraform copies in Anthropic's documentation is for review only. Those copies show each role's policy, but a setup made from them fails **Test setup**.